Oskar handles model access requests for his company's cloud account. A development team wants to run automated vulnerability scans there and asks him which models to enable. One of them is still waiting for sign-off, and the team wants to start this week.

For the Claude Security Plugin's GitHub Action on a cloud provider, the account must serve three models:

- Claude Fable 5.2 runs the scan, unless the `model` input names another model.
- Claude Sonnet 5, set by `default_sonnet_model`, runs supporting steps and the classifier that checks the scan's commands.
- Claude Opus 4.8, set by `default_opus_model`, is the fallback in a Fable scan.

The pending model is Fable, and the team can start without it by setting `model:` to the value of `default_opus_model`. With the Google Cloud name for Opus 4.8, that looks like this:

```yaml
          model: claude-opus-4-8
          default_opus_model: claude-opus-4-8
```